Nadia, a researcher who generates reports with Claude Code on macOS, wants finished files to open automatically. The sandbox makes `open` fail with error `-600`, and she doesn't want to let sandboxed commands in general control other apps just to fix that one.

The broad option is `sandbox.allowAppleEvents`, which lets sandboxed commands on macOS send Apple Events and launch other applications unsandboxed with no prompt. For a single tool, Claude Code offers a narrower route: add a pattern such as `open *` to the `excludedCommands` setting. That tool then runs outside the sandbox, and `sandbox.allowAppleEvents` can stay at its default of `false`.

This route carries its own risk, which Nadia should weigh first. An excluded `open` command can launch any file or app, and that includes one that Claude wrote.